**Models supporting `effort` on the Claude API**

The `effort` parameter is available on the Claude API through the Messages API and through Managed Agents, with an identical model list for both:

- Claude Fable 5.2, 5.1 and 5
- Claude Mythos 5.2, 5.1, 5 and Claude Mythos Preview
- Claude Opus 5.6, 5.5, 5, 4.8, 4.7, 4.6 and 4.5
- Claude Sonnet 5.6, 5.5, 5 and 4.6
- Claude Haiku 5.5

Other platforms, such as Amazon Bedrock, have their own lists.